An empty Google Cloud Storage bucket has been sitting in a fitness-coaching startup's project for months, and a developer hopes to hand it to Anthropic for Sealed Safety Data instead of making another. A fallback idea is a fresh bucket called `google-claude-data`.

Neither works for customer-owned storage in Enterprise Frontier Safeguards (beta). When the Admin API registers an External Storage, Anthropic's record of the bucket, `provider_config.bucket_name` must be a new name, because the Terraform file downloaded from the Claude Console creates the bucket. The name must also meet these rules:

- It has 3 to 63 characters, all lowercase letters, digits or hyphens.
- Its first and last characters are a letter or digit.
- It doesn't start with `goog`.
- It doesn't contain `google` anywhere.

The old bucket fails the new-name requirement, and `google-claude-data` breaks the last two rules. A name such as `acme-claude-retention` has the required form.